A team is porting a log-analysis agent from Python to Rust. The Python version handed its functions to an SDK helper that called them whenever Claude asked and kept going until an answer arrived. Searching the Rust client for the equivalent turns up nothing.

That helper is the tool runner, a beta feature of Anthropic's Python, TypeScript, C#, Go, Java, PHP and Ruby SDKs. The Rust SDK has no tool runner. A Rust application handles tool use with the manual loop, meaning that its own code does what the runner would otherwise automate. It sends the request, checks whether Claude asked for a tool, runs that tool, sends the result back and keeps the conversation state, repeating until Claude returns a message without a tool use.

The manual loop is also the recommended approach, even where a runner exists, for human-in-the-loop approval, custom logging or conditional execution.